Meir Amiel, Salesforce's President and Chief Trust and Infrastructure Officer, linked model capability to the demands placed on the systems around a model. In an interview Anthropic published on December 18, 2026, he said models have become more capable and that "as their capabilities increase, the bar for the surrounding system has to rise too." His conclusion was that security, privacy, and controls need to be built into the architecture from the beginning.